**Q: How do I stop people from clicking "Always allow" on connector tools that can change data? And what happens to approvals they've already saved?**

Set `mcpWriteToolsAlwaysAllowEnabled` to `false`. Claude Desktop v19.9903.0 (2026-12-10) added this setting for third-party (3P) deployments. With `false`, people can't choose "Always allow" outside Code for connector tools that aren't marked read-only. Approvals that they already saved for those tools stop applying there as well, with one exception: scheduled tasks, where the saved approvals keep applying. Two limits define its reach. It applies outside Code, and it covers only the tools that lack a read-only marking, so a connector tool marked read-only isn't among those that it restricts.